**Why adding up every row gives the wrong total**

Building a status bar for a code-review bot, Callum summed every row of the context breakdown and called the result "used". The figure was far too high.

The rows describe different things. In the TypeScript Agent SDK, each row of the `/context` breakdown is an `SDKContextUsageCategory`, and its `kind` says what the tokens are:

- `used`: content that occupies the context window.
- `free`: the remaining window.
- `buffer`: the compaction reserve.
- `deferred`: tool schemas that Claude Code holds out of the window and excludes from the usage calculation, listed for awareness.

Callum should filter the `categories` array of `SDKContextUsage` (exported from Agent SDK v0.3.232) before adding:

```typescript
import type { SDKContextUsage } from "@anthropic-ai/claude-agent-sdk";

const usedTokens = (usage: SDKContextUsage) =>
  usage.categories
    .filter((row) => row.kind === "used")
    .reduce((sum, row) => sum + row.tokens, 0);
```